Students upload photos of handwritten algebra, and sometimes a PDF worksheet, to a homework checker built on Claude. The developer already saves these uploads as separate files during eval runs, but the transcripts give no hint of which file belongs to which message.

Eval hill-climbing traces (`/claude-api hillclimb`) connect the two with a markdown reference placed at the point in the turn where the payload appeared. For an image, the form is:

```
![](<path from flow root>)
```

The path is written from the root of the flow directory, the folder that holds the run's variants. Anything that is not an image, such as the PDF worksheet, gets a markdown link instead. With these references in place, the report shows a thumbnail for each photo, and the analyzer subagent that proposes changes can open the real sidecar file.